A robotics company wants one Claude agent to coordinate engineering work and hand code review to a second agent. Both are files in the same folder, and the developer doesn't want to hard-code the reviewer's ID.

With `ant apply`, the lead agent can name its subagent, the agent it delegates to, by relative path. This is `agents/lead.md`, next to `agents/reviewer.md`:

```markdown
---
name: Engineering lead
model: claude-opus-5-6
multiagent:
  type: multiagent_20261001
  subagents:
    type: enabled
    predefined_agents:
      - ./reviewer.md
---

You coordinate engineering work. Delegate code review to the reviewer.
```

`ant apply` creates the reviewer first and fills in its real ID. The version requirement is higher than the 1.30.0 that the command needs in general. A path under `multiagent.subagents.predefined_agents` or `multiagent.workflows.predefined_agents` requires `ant` CLI 1.40.0 or later.